**Q: I'm new to this. Can I forward a spreadsheet from the /claim-chart skill to anyone who's interested, or does it carry some kind of warning?**

It carries a warning. The /claim-chart skill in the litigation-legal plugin (Anthropic's claude-for-legal repository) tells Claude to put the work-product header in the spreadsheet's top row, with a notice alongside it. The notice says the chart is derived from documents that may be privileged, confidential, or both, and that it inherits their privilege and confidentiality status. It warns that "distribution beyond the privilege circle can waive privilege." It also directs you to store the chart with the matter's privileged files and to make distribution decisions deliberately. It closes by stating that nothing in the chart has been filed or served and that it is a draft for attorney review.